**Marking a deadline complete wipes it from the file, right?**

No, the entry is kept. When you run `/deadlines --complete [id]` in the legal-clinic plugin from anthropics/claude-for-legal, the skill sets `status: completed` and fills `completed_date` with today's date. The deadline then drops out of active reports, but it remains in `deadlines.yaml`, the clinic's deadline ledger. There is also a check built into this mode: the skill tells Claude to confirm with the student that the underlying work is really finished and has been filed or submitted.